Someone who wants to follow Model Context Protocol (MCP) proposals on tool result shape, stability, or audience has three places to look. Chat happens on Discord in `#core-primitives-wg`. Proposal development happens on GitHub in `modelcontextprotocol/core-primitives-wg`. Proposal review and technical discussion fill a 60-minute meeting held every week, the Working Session of the MCP Core Primitives Working Group.